**Our old habit was to pin Claude requests to a date-stamped model ID. What's the dated version of Claude Opus 5.6?**

Claude Opus 5.6 has no dated ID listed. Send its alias, `claude-opus-5-6`, as the model ID in your Claude API requests. An alias is the short model name, and it is the form to use wherever one is available.

Among the 18 current Claude models, Claude Haiku 4.5 alone has a separate dated full ID, `claude-haiku-4-5-20251001`, and even there the alias `claude-haiku-4-5` is the recommended string. The other 17 are listed by alias only. Don't append a date to an alias to recreate the old pattern, because guessed or constructed model IDs cause API errors.